A satellite-imagery company replays yesterday's successful job with identical inputs, and this time a tile-stitching script dies with an error. The code hasn't changed.

The ceiling may have. With async tools in Claude Managed Agents (beta, header `managed-agents-2026-04-01`), the server caps the combined memory of all open scripts on a thread. Every script counts, along with its data and its open calls. The cap isn't constant: it can drop while other threads or sessions are consuming a lot of memory.

Once the total goes past it, the server ends one or more scripts, closes the calls they had open, and gives the agent an error. The stitching script may not even be the culprit, since the script that ends isn't always the one that crossed the limit. Look at the thread's total rather than at the script that died.